Zyte Web Data, a web scraping plugin for Claude Code, does three things automatically according to its marketplace listing. It discovers the fields that can be extracted from a target website. It generates web-poet page objects, the code that extracts data from pages, along with pytest test suites. It then wires everything into standard Scrapy projects, which the user can run independently.